**Placement and scope of `--set setup.force=true`**

`--set setup.force=true` is the flag you add to `helm upgrade` when a Claude Enterprise MCP tunnel's domain or ID correction reruns setup on an install whose server certificate setup issues. It goes directly after the values file:

```bash
-f values.yaml --set setup.force=true
```

Only Helm installs that don't use Argo CD take the flag. On Argo CD, leave `setup.force` out and start a full sync, immediately after the stored domain has been removed.